Skiers ask a rental shop's chat agent whether boots are available in their size. The agent, on Claude Managed Agents, calls the shop's custom tool `check_sizes`. The developer sees a gap in the agent's activity and wants to know what fills it.

In an OpenTelemetry trace, a custom tool call splits the work into two `anthropic.session.turn` spans:

1. The model asks for the tool, and the first turn ends with the stop reason `requires_action`.
2. The Anthropic SDK's session tool runner runs the tool, shown as `anthropic.custom_tool_use check_sizes`. Spans from the shop's own code can sit inside it.
3. The runner sends the result with `sessions.events.send`, and a second turn starts.

The gap is the tool run. The SDK emits that span, so she needs SDK tracing set up to see it.